**Python SDK, listing Claude Tag Bundles: what order, and how is it paged?**

The newest Bundles come first, and iterating over the result pulls in further pages for you:

```python
import anthropic

client = anthropic.Anthropic()

bundles = client.beta.organization.claude_tag.bundles.list()

for bundle in bundles:
    print(f"{bundle.id}: {bundle.display_name}")
```

The call covers your organization's Bundles, the named sets of access that Claude uses in Slack. Underneath, the response is a paginated list: the Bundle objects sit in the `data` array, next to a `next_page` field. A sample response with a single Bundle has `"next_page": null`. The Claude Tag API is in beta for Claude Enterprise organizations only, and this read needs an Enterprise Admin API key with the `read:claude_tag` scope.